# Decision guide: which Fable 5.2 launch offer does my Claude account get?

Work through these questions in order. A Fable limit reset, mentioned below, gives back usage you've spent on Claude Fable 5.2, Fable 5.1, or Fable 5.

**1. Is your plan excluded?** Stop here if you're on the Free plan, a self-serve Enterprise plan, a usage-based Enterprise plan, or a standard seat on a legacy seat-based Enterprise plan. None of these gets a launch offer. Fable limit resets are also unavailable on HIPAA-ready Enterprise plans.

**2. Did you meet the billing cutoff for resets?** Paid billing had to be in place before November 9, 2026 at 10:00 am PT.

- For a Team or Enterprise seat, the organization's billing is what counts, and you must have joined the organization before that time.
- If your subscription began before the cutoff but is still in a free trial, the resets arrive when it converts to paid.
- A self-serve Team trial is treated as paid.

**3. Are you on Pro or a standard Team seat?** You get a week of included Fable models, up to 50% of your weekly usage limits. Meeting the cutoff adds a single reset, which expires on November 16, 2026 at 11:59 pm PT.

**4. Are you on Max, Ultra, a premium Team seat, or a premium seat on a legacy seat-based Enterprise plan?** Your reset count depends on how long you've been a paid subscriber:

| Paid subscription length | Resets |
|---|---|
| Less than six months | One |
| Six to 12 months | Two |
| More than 12 months | Three |